**Halfway through a chat I inserted a system message telling Claude to answer in bullet points. I figured system messages are exempt from summarizing. Will it still apply after I compact?**

It won't, if that message sits inside the summarized range. On-demand compaction on the Claude API (beta header `compact-2026-09-04`) replaces a stretch of `messages` with one signed `compaction` block that holds a summary. Mid-conversation `role: "system"` messages in that stretch get no exemption: they are summarized along with the user and assistant turns. Once the block takes their place, their text instructions stop applying.

If you still want bullet points, repeat the instruction in a new `role: "system"` message placed right after your next new `user` turn, and keep it in the history.